**How to Start a Documented Command File**

These steps follow the complete command template in the documentation-patterns reference of the plugin-dev plugin's command-development skill (anthropics/claude-plugins-official). The finished Claude Code slash command file stacks YAML frontmatter, an HTML comment block of documentation, and the implementation.

1. **Write the frontmatter.** Between `---` lines at the top, give `description` a clear, actionable text of fewer than 60 characters. Add `argument-hint`, such as `[arg1] [arg2] [optional-arg]`, then `allowed-tools`, such as `Read, Bash(git:*)`, and `model`, such as `sonnet`.

2. **Open the comment block and explain the purpose.** After `<!--` and the metadata lines, use PURPOSE to state why the command exists: the problem it solves, its use cases, and when it should and should not be used.

3. **Show the syntax.** USAGE gives the invocation pattern, separates required from optional arguments, and notes default values.

4. **Detail the arguments.** Under ARGUMENTS, describe each one, including its type, its valid values or range, and its default.

5. **Add examples.** EXAMPLES should span common use cases and edge cases and show expected outputs.

The template's versions of steps 3 to 5 read:

```markdown
USAGE:
  /command-name arg1 arg2

ARGUMENTS:
  arg1: Description of first argument (required)
  arg2: Description of second argument (optional, defaults to X)

EXAMPLES:
  /command-name feature-branch main
    → Compares feature-branch with main

  /command-name my-branch
    → Compares my-branch with current branch
```

6. **Finish the comment and write the implementation.** Complete the remaining comment sections and close the block with `-->`. Below it, write the prompt content, explain what will happen, guide the user through the steps and provide clear output.